# Briefing: Host Caption Controls in the Zoom Video SDK for Web

**Background.** A guide to live transcription in the Zoom Video SDK for Web ships inside the video-sdk skill of the Zoom plugin, which is a partner-built Claude plugin kept in the GitHub repository anthropics/knowledge-work-plugins. The guide names two conditions for using the feature: the Zoom account must have live transcription enabled, and the feature must be available in the session.

**What the host can do.** The host has two controls on the transcription client, which is obtained with `client.getLiveTranscriptionClient()` after joining. Each control takes a boolean. One locks or unlocks the transcription language. The other disables captions for everyone or enables them, and because the method is named `disableCaptions`, passing `false` is what enables them.

```javascript
await transcriptionClient.lockTranscriptionLanguage(true);  // Lock
await transcriptionClient.lockTranscriptionLanguage(false); // Unlock

await transcriptionClient.disableCaptions(true);  // Disable
await transcriptionClient.disableCaptions(false); // Enable
```

**What the interface listens for.** Three events pass a single boolean to their handlers. `caption-enable` reports that captions were enabled or disabled. `caption-language-lock` reports that the host locked or unlocked the transcription language. `caption-host-disable` reports that the host disabled captions.

**How the guide responds.** Its handlers show or hide the caption UI and switch the language selector off or on, using functions that the application defines.

```javascript
client.on('caption-language-lock', (isLocked) => {
  if (isLocked) {
    disableLanguageSelector();
  } else {
    enableLanguageSelector();
  }
});

client.on('caption-host-disable', (isDisabled) => {
  if (isDisabled) {
    console.log('Host has disabled captions');
    hideCaptionUI();
  }
});
```

The handler for `caption-enable` calls `showCaptionUI()` when the value is true and `hideCaptionUI()` when it is false.